`summary.headline_metric` is an optional metric id in the hillclimb v2 `state.json` for Claude Platform eval reports. It names the metric over which the `test`, `val` and `train` scores were computed, and it supplies the title of the score-by-split chart. Each split is an optional `SplitScore`. `test` is the headline and is shown with CI (confidence interval) bars.

```ts
summary?: {
  headline_metric?: string,
  test?:  SplitScore,
  val?:   SplitScore,
  train?: SplitScore,
}
```